Before sending a Messages API request that mixes file editing with other Claude tools, check the tool version against the `model` value. In the Python SDK call below, `claude-opus-5-6` is paired with `text_editor_20250728`, and other tools would be listed in the same `tools` array. Keeping version and model matched is a requirement for using the text editor tool together with other tools.

```python
client = anthropic.Anthropic()

response = client.messages.create(
    model="claude-opus-5-6",
    max_tokens=1024,
    tools=[
        {
            "type": "text_editor_20250728",
            "name": "str_replace_based_edit_tool",
        }
    ],
    messages=[
        {"role": "user", "content": "Add docstrings to utils/helpers.py."}
    ],
)
```